An operations lead who works with several fund-owned companies has limited time for AI projects. He needs to know which companies are worth starting with, which small projects pay off most, and whether one idea could serve several companies.

Those three questions match the output of the `ai-readiness` command in the private-equity plugin of Anthropic's anthropics/financial-services repository. The command tells Claude to load the `ai-readiness` skill and scan portfolio companies for AI leverage. The scan has three parts:

- A go / no-go gate for each company.
- Quick wins ranked by EBITDA impact (earnings before interest, taxes, depreciation and amortization). The ranking runs across the portfolio.
- Replays, which hit multiple companies at once.

He gets a per-company decision alongside two cross-portfolio views. According to the repository's README, such output is draft analyst work product staged for human sign-off, and he is responsible for verifying it.